An Android developer is putting Zoom's web chat assistant inside her company's app. She is unsure at what moment her app should connect its own code to the page: right away, or after some signal.

Zoom's Virtual Agent samples answer this, according to the samples validation in the Zoom plugin's virtual-agent skill (anthropics/knowledge-work-plugins). The validation confirms that the Android and iOS samples gate native bridge registration on the `zoomCampaignSdk:ready` event. The native bridge is the link through which the JavaScript in the WebView and the app's native code talk to each other.

The order is therefore fixed: wait for `zoomCampaignSdk:ready` first, and register the bridge only after that event has arrived. The validation lists this among its confirmed relevant patterns.